Omar sells pastries from two storefronts and rings up everything through Square. He asks Claude what has been selling so he can decide what to feature next month, and he wants both shops counted.

The content-strategy skill in Anthropic's Small Business plugin handles Square in two stages, because Square requires a location ID first. Claude begins by discovering which locations are available on the account with this call:

```
make_api_request(service="locations", method="list")
```

With the list in hand, Claude fetches orders for each location. For Omar, that means the orders from both storefronts are pulled rather than just one. Square needs no business profile setup under this skill, unlike QuickBooks, but the location lookup has to come before the orders that feed his 30-day content brief.